Agent Skills support varies from one Claude product to the next. A Skill is a package of instructions, metadata and optional scripts, and it is either pre-built by Anthropic (PowerPoint, Excel, Word, PDF) or custom, meaning you write it. The Claude API accepts both kinds, and so does claude.ai. Claude Code accepts custom Skills but does not offer the four pre-built document Skills. Claude Managed Agents can also use Skills.